Open, read, close: the event stream of a Claude Managed Agents session (beta) goes through those stages in a shell script built on Anthropic's `ant` CLI. Before writing it, check for `jq` and for `ant` at version 2.14.1 or newer. To open, `exec {stream}< <(ant beta:sessions:events stream --session-id "$SID" ...)` parks the command's output on a file descriptor. To read, `while IFS= read -r -u "$stream" event` takes events from that descriptor. To close, `exec {stream}<&-` runs once the loop ends. The `<(...)` construct that makes the first step possible is process substitution.